**One model, different IDs per provider**

Claude Opus 4.8 goes by different identifiers depending on which upstream a Claude apps gateway sends inference to. On bedrock it is `us.anthropic.claude-opus-4-8`, and on mantle it is `anthropic.claude-opus-4-8`. The anthropic, anthropicAws and vertex upstreams all use plain `claude-opus-4-8`, while foundry uses the name of your own deployment. These per-upstream IDs are recorded in `gateway.yaml` in the `upstream_model` map, which sits beside `id` and `label` in an entry of the `models` list.

```yaml
models:
  - id: claude-opus-4-8
    label: Claude Opus 4.8
    upstream_model:
      bedrock: us.anthropic.claude-opus-4-8
```